**Automated setup, with key custody left to you**

No one has to copy a tunnel token or upload a certificate when the software in your network does it all: obtaining short-lived API tokens from your identity provider, pulling the tunnel token from the Tunnels API, and creating a CA and server certificate on your side. Anthropic is sent only the CA's public certificate, while the private key stays put. Protecting those keys and replacing the server certificate ahead of expiry remain with you. For MCP tunnels, a research preview on Claude Platform, this mode is called programmatic access.